**Q: How do I know `allowedAdminConsoleOrgUUIDs` worked?**

Test it on one of the computers where you deployed the managed setting. Have a developer sign in to your organization in Claude Code, then run `/status`. Find the **Setting sources** row: it should list `Enterprise managed settings (remote)`, which shows that your Enterprise Admin Console settings are among the session's sources. If that entry is missing, confirm that Claude Code is 2.1.336 or later, since older versions ignore the setting, that `forceLoginOrgUUID` is gone from the managed settings, and that you copied the **Organization ID** and not the **Parent organization ID**.